**Comparison: earlier approaches and Base44 with Claude**

Base44, now part of Wix, makes app creation accessible to people who don't write code. It takes a natural language description and produces a fully functional application, including backend, database, user logins and analytics. Anthropic's Claude Platform case study of the company contrasts older ways of working with Base44's use of Claude.

| Area | Earlier approach | Base44 with Claude |
|---|---|---|
| Stating what to build | Most app-building tools required users to think like developers. | Building an app requires describing what you want rather than knowing how to code it. |
| Interface quality | Interfaces looked raw and unfinished, and developers or designers were needed before apps were production-ready. | Designs feel ready to use without redesign. |
| Base44's product work | A very small team could not feasibly have covered as much at that stage. | The team built and maintained a much broader range of features, fixes and iterations. |
| Base44's marketing emails | They required multiple tools and iterations. | They are drafted and coded in one place. |

The first two rows are the two gaps that Base44 needed an AI to bridge: understanding intent from natural language, and producing apps that worked and looked professional from the start. The last two rows concern Base44's own staff rather than its customers, since internal teams at the company also rely on Claude for operational tasks.